**Prompt and harness review in a Claude Fable 5.2 migration**

The prompt and harness review is the second step of migrating to Claude Fable 5.2, and it follows setting `effort`. A harness is the code and text that run the model as an agent. In this step, read everything carried over: system prompts, skills, agent files, memory files, notes, and harness text. Remove or test the practices designed for earlier models, such as standing instructions to delegate, instructions to think less, and a token budget shown to the model in the prompt.